**Why Zoom SDK callbacks can stay queued forever on Windows**

Callbacks that never execute in a Zoom Meeting SDK for Windows program trace back to how the SDK delivers async events: through Windows COM/messaging. The Zoom plugin's zoom-meeting-sdk-windows skill explains that those events sit in a message queue until the application pulls them out and dispatches them. The call that does the pulling is `PeekMessage()`, and so the skill says the application must run a Windows message loop built around it.

```cpp
while (PeekMessage(&msg, NULL, 0, 0, PM_REMOVE)) {
    TranslateMessage(&msg);
    DispatchMessage(&msg);
}
```